**Seeing which user profiles your organization has**

An organization that wants to review its user profiles through the Claude API, starting with the latest additions, needs no special sort settings, because newest first is the default order. The call for this job is a `GET` request to `/v1/user_profiles`, the endpoint named List User Profiles. Its results cover the user profiles in the calling organization.